**Matching a lifecycle hook's session to a token**

Lifecycle hooks in Claude Code self-hosted environments (Team and Enterprise plans, public beta) see the session as `CLAUDE_RUNNER_SESSION_ID`, while the session token writes the ID in `cse_...` form. The two line up once you swap the token's `cse_` prefix for `session_`. No conversion is needed against `CLAUDE_CODE_REMOTE_SESSION_ID` or the suffix of `sub`, which are identical to the token's value. The claim that carries it is `ccr:session_id`.